The ai-governance-legal cold-start interview, a setup skill in Anthropic's claude-for-legal repository, lists five prompts for mapping a company's AI regulatory footprint. The first is jurisdictional footprint: where customers, employees, data subjects and business operations are, and whether AI touches people in any of those places. The second is cross-border AI regimes, meaning whether other jurisdictions' AI regimes reach the company's activity when it has users, customers or employees outside its home jurisdiction. The remaining three are US state AI laws, sector regulation and contractual requirements.